**Specification work of the MCP File Uploads Working Group**

The Model Context Protocol (MCP) File Uploads Working Group has specification work in its scope, carried out through SEPs, which are proposals for the MCP specification. Those SEPs define three things. The first is declarative file input descriptors, placed on tool input schemas and on elicitation request schemas. The second is the wire encoding used for file content. The third is the set of handling requirements that apply on the host side.